**A valid token that gets a 401**

A backend developer saved his weather API token in a file on the machine running Claude Code's self-hosted Agent Proxy. The test from a session returns 401, even though the token itself is valid. His file contains only the raw token.

He is using a secret reference, where the credential on claude.ai holds `secret:<id>` and the proxy reads the real value from its own side. The proxy removes trailing newlines from that value and reads the rest exactly as stored, so the value must already be in the format its credential type needs.

For a bearer credential, the stored value is the whole header value, prefix included. His file should contain `Bearer `, with its space, followed by the token:

```text
Bearer <token>
```

A newline at the end of the file does no harm.